One finding stays, one is resolved and one is new: that is what a correct resumed review looks like in the Python Claude Agent SDK repository reviewer from the Claude Cookbook. In the recorded runs, the first review reported F1 (no zero guard in `app/math_utils.py`) and F2 (`app/config.py` printing the whole environment), the two planted defects it had to catch. After a fix to F1 and the addition of `app/retry.py`, the follow-up kept F2, listed F1 under `resolved`, and added F3 for the unlimited retry. The recipe calls this expected outcome the three-part delta.